**Questions and Answers on Anthropic's Enterprise AI Transformation Guide for Retail**

*What is the guide?*
It is an Anthropic publication that identifies three steps separating the AI leaders pulling ahead from the laggards. Anthropic announced it in a claude.com article, "How leading retailers are turning AI pilots into enterprise-wide transformation."

*What experience is it based on?*
The guide draws on Anthropic's work with organizations that are seeing measurable return on investment (ROI). When it announced the guide, Anthropic said it had spent the past year with retail organizations at different stages of adopting AI.

*What problem does it address?*
Anthropic's view is that most enterprise AI initiatives start strong and stall fast. Among the retailers it worked with, some were caught in "pilot purgatory," and others were scaling AI across thousands of employees.

*Does Anthropic blame stalled projects on too little spending?*
Anthropic argued that investment alone is not the bottleneck. It made that point after citing PwC's finding that 88% of executives planned to raise their AI investment that year.

*Is there an example of AI reaching a large workforce?*
L'Oréal is one that Anthropic highlights. The company built a multi-agent system, in which several AI agents cooperate, with Claude at its core. The system orchestrates 15+ specialized agents that together transform user questions into insights and visualizations, and it serves 44,000 employees across 150 countries.